**Q: My paused response has half a sentence in `incomplete_content`. I figured I'd paste it into the assistant message so Claude knows where it left off. Good idea?**

Don't do that. In Resumable Messages, the Claude API beta that continues one turn across requests (header `resumption-2026-10-08`), `incomplete_content` is purely informational. It shows output that wasn't finished when the turn paused, for example:

```json
"incomplete_content": [{ "type": "incomplete_text", "text": "An ind", "citations": null }]
```

Its items must stay out of `messages`. The resumption token in `stop_details.resumption` already stands for the unfinished block, and the API replays that block when you resume. Your next request needs the complete blocks from `content` in an `assistant` message, plus the token in `resumption.token`.